`content_block_delta` is the Server-Sent Event that delivers generated text in a Claude Messages API stream. It has an `index` identifying the block and a `delta` object of type `text_delta`, whose `text` field holds the piece of output. `content_block_stop` later closes the block that has the matching index.

```
event: content_block_delta
data: {"type":"content_block_delta","index":0,"delta":{"type":"text_delta","text":"Hello"}}

event: content_block_stop
data: {"type":"content_block_stop","index":0}
```